**Choosing a control to limit Claude in a channel several Grid workspaces share**

Admins who want less Claude activity in a channel spanning multiple Slack Enterprise Grid workspaces should pick by goal. Keeping use to people in your Claude organization calls for restricting who can use Claude. Getting it out of one channel calls for `/remove @Claude`. Halting new conversations calls for turning off the **Slack** page's enable switch. What shouldn't be counted on to stop Claude Tag for the whole channel is a blocked channel pattern or the enable switch of a single workspace or channel.